**Q: I'm trying to run a Skills request and the SDK says `betas` isn't recognized. My call is `client.messages.create(container={...}, betas=[...])`. What am I doing wrong?**

The call is going to the wrong method. The CLAUDE.md of the Skills cookbook in anthropics/claude-cookbooks lists this as a known gotcha: the `betas` parameter is not recognized on `client.messages.create()`. Any request that passes `betas=[...]` has to go through the beta namespace, `client.beta.messages.create()`. In the cookbook's corrected example, the arguments stay the same and only the method path changes.

```python
# Wrong
response = client.messages.create(container={...}, betas=[...])

# Correct
response = client.beta.messages.create(container={...}, betas=[...])
```